`$message->usage`, on the response from `$client->messages->create(...)` in the Anthropic PHP SDK, holds the two fields used to verify prompt cache hits on the Claude API. They are `cacheCreationInputTokens` and `cacheReadInputTokens`. Like the `cacheControl` key that marks a block for caching in the request, both names are camelCase.

```php
echo "Cache creation: {$message->usage->cacheCreationInputTokens}\n";
echo "Cache read: {$message->usage->cacheReadInputTokens}\n";
```